Common Gotchas is a numbered list of pitfalls in the Domain Reference File Template, part of the data-context-extractor skill in Anthropic's Data Analyst plugin. Each item names a pitfall and explains it, with room to set an incorrect approach beside the correct one:

```markdown
1. **[GOTCHA_1]**: [EXPLANATION]
   - Wrong: `[INCORRECT_APPROACH]`
   - Right: `[CORRECT_APPROACH]`

2. **[GOTCHA_2]**: [EXPLANATION]
```

The tips that accompany the template advise documenting gotchas prominently, on the grounds that these save the most time.